A university's auto-grading service starts many agent sessions at deadline time, each fetching a student repository and pushing feedback. The department's small Git host struggles under the burst, and the staff also want to rule out an enormous accidental upload.

A self-hosted Claude Managed Agents server has a limit for each concern. `git.max_concurrent_transfers` (`CMA_GIT__MAX_CONCURRENT_TRANSFERS`) is the most Git requests that one server carries at once. It defaults to `32` and can go as low as `1`. The cap applies to each server, which matters if you run several.

`git.max_push_bytes` (`CMA_GIT__MAX_PUSH_BYTES`) is the most bytes a single push can send. Its default is `2147483648` (2 GiB) and its minimum is `1048576`.

```yaml
git:
  max_concurrent_transfers: 8
  max_push_bytes: 10485760
```

These example values allow eight simultaneous Git requests per server and pushes of up to 10 MiB. Restart the servers to apply them.